A contractor named Bea returns to a hospitality client's project after a break and finds that every request fails with `401 Invalid authentication credentials`. She is tempted to keep signing in until it sticks.

One attempt is enough to tell what is wrong. Bea runs `/status` in Claude Code, and it shows only her login as the credential. In that case she runs `/login` once, because a fresh login replaces a credential that was revoked. If requests succeed afterward, she is done.

If the same message returns for the same login account, the account or organization is no longer active. Bea should then check the account and organization that `/status` reports and ask the organization admin to restore her access.